**ID and version fields on a Plugins API plugin object**

In the Claude Enterprise Plugins API, a plugin object carries these identifier and version fields:

| Field | Value |
| --- | --- |
| `id` | Prefixed `plugin_` |
| `marketplace_id` | Prefixed `marketplace_` |
| `served_version_id` | Prefixed `pluginver_`; the version members are served |
| `latest_version_id` | Prefixed `pluginver_`; the newest version |
| `served_version_pinned` | `false` until the plugin is pinned, `true` from then on |

The pin is set by choosing the served version with `POST /v1/organizations/plugins/{plugin_id}`, and it holds back later uploads made through the API. An example plugin ID is `plugin_01Hq3vX8kZcN2mB7pR4tY9wL`.